After the pre-release sweep of a video game's translated dialogue, the localization tool should stop launching parallel reviewers for every string. Its developer plans to replace the delegation tool with a more restrictive one.

That swap is unnecessary. In Anthropic's orchestration mode example for the Claude API (a session-level switch for parallel subagents), the same Workflow tool stays in place and returns to per-request opt-in when the mode goes off. The Python example announces this once, in a mid-conversation system message:

```python
MODE_EXIT = (
    "Orchestration mode is off. The Workflow tool's standard opt-in rule applies again."
)
```

The tool's description already holds both rules: standing consent while the mode is on, and otherwise use only when the user explicitly asks for a workflow. A translator can still request one. Mid-conversation system messages require a model and platform that support them.